**Q: Quality Supervisor plugin: which host does it connect to for Qase?**

It connects to `mcp.qase.io`. The Claude marketplace listing for Quality Supervisor shows an included connector named Qase, described as "Connects to mcp.qase.io". That connector comes as part of the plugin, alongside its eight analysis components, the `/quality-report` command, `quality-supervisor` and a PreToolUse component.

The listing also says that the plugin is driven through the Qase MCP server, with Qase as the system of record for analyses such as coverage gaps, failure triage and release readiness.